**Q: I run a department and I've been asked to bring in Claude Cowork, but I've never led a software rollout before. I heard Anthropic's deployment guide explains how to set up a pilot. Is that right, and does it go any further?**

That's right, and it covers the stages on either side of the pilot as well. "Deploying Claude across your organization: How Anthropic uses Cowork" walks through how to deploy Claude Cowork across a business function. It addresses three things: where to start, how to structure a pilot, and best practices for scaling what works. A department lead can therefore use Anthropic's guide for the first decision about where to begin, for the design of the trial, and for the later expansion of whatever proved useful.